**An order lookup and an order cancellation**

A retail agent built on Claude Managed Agents (beta) might have one tool that looks up orders and another that cancels them permanently in an outside system. Like most tools, the lookup can follow the general recommendation of `auto`. The cancellation is different: its effect lands outside the sandbox and can't be reversed, and a shopper's forwarded message alone shouldn't set it off. Either reason calls for setting that tool's `permission_policy` to `always_ask`.